**Inherited a repo that adds and drops Claude tools between turns using a preview version of the feature. Is changing the header string enough?**

No, there are two updates. The earlier previews of mid-conversation tool changes used a different beta header and different block shapes, and both are deprecated. Send `inline-tools-2026-09-15` or `mid-conversation-tool-changes-2026-07-01` (the only choice on Bedrock Mantle and Vertex), and rewrite the blocks as `tool_addition` and `tool_removal` on a system message. A current removal in Python:

```python
{"role": "system", "content": [
    {"type": "tool_removal", "tool": {"type": "tool_reference", "name": "get_weather"}},
]}
```

A removal must sit immediately before an assistant message or last in `messages`. Check the model while you are there: Claude Opus 5.6 and Claude Sonnet 5.6 support the beta, and Claude Sonnet 5 does not.